`grounding.py` is a module of `commerce_common`, the package of mechanisms shared by the shopping and merchant agents in Anthropic's anthropics/commerce-agents repository. Its contents are `GroundingRule`, the matchers and `first_forced_tool`. One restriction applies to the whole module: the package's README marks it as being for earlier models only.